Plan and organization type decide first whether claude.ai Security posture data reaches the Compliance API. For a Claude Console organization, or one on any plan other than Claude Enterprise, the results endpoint returns 404 and the Activity Feed holds no Security posture activities. A Claude Enterprise organization gets both when Security posture is available to it and its parent organization has the Compliance API enabled. Reading the data then takes a Compliance Access Key holding the scope that matches the feed or the endpoint.